# Why the crm-autopilot Skill Builds a Small CRM

Anthropic's Small Business plugin, published in the GitHub repository anthropics/knowledge-work-plugins, contains a skill called crm-autopilot. One of its reference files, "The Lightweight CRM," covers owners who have no CRM (customer relationship management system) at all. The skill describes these owners as a large share of the small business segment, and it holds that telling them to go buy HubSpot is not an answer. It instructs Claude to build them a CRM in a spreadsheet or Notion and maintain it exactly the same way.

The design is deliberately small. It has four tabs: Contacts, Deals, Activity and Queue. Claude is told to resist adding more, on the reasoning that every extra field goes stale and makes the sheet feel like homework.

Deal stages follow the same restraint. There are four of them, New, Quoted, Won and Lost, and the skill sums up the rule as "Four stages, not eight." Its argument is that owners without a CRM need to know what to do next, not a pipeline taxonomy, and that each added stage leaves more records sitting in the wrong one.

A small design is not to be presented as a downgrade. For most of these owners, the skill notes, it is the first time their pipeline has existed anywhere but their head. The sample introduction it gives Claude says "It's not a toy" and closes with "And it exports cleanly if you ever move to a real CRM." The skill singles out that last sentence as the one that matters, because owners avoid spreadsheet systems out of fear of being stuck in one.